A startup founder's day mixes three kinds of work: talking through a pitch, offloading a chore she'd rather not do herself, and making a small internal tool. She has installed the Claude desktop app and wonders where each job belongs.

The Claude desktop app offers three ways of working with Claude:

- **Chat** is for turn-by-turn work.
- **Cowork** is for handing work off.
- **Claude Code** is for building software.

The pitch discussion, where she replies to each response before going further, belongs in Chat. The chore she wants to hand over goes to Cowork. The internal tool is software, so she builds it with Claude Code. To choose among them for any new job, she asks whether she wants to go back and forth, hand the work off, or build software.